A lead of 6-18 months ahead of a government solicitation is the window in which one Claude marketplace plugin claims to detect buying intent. According to its listing, the intent is verifiable and is surfaced before the solicitation exists at all, with the aim of giving sellers more pipeline (more prospective deals to work on). The plugin making this claim is Pursuit, which is built for teams selling to the public sector.